**Reading the pod list after a Kubernetes tunnel change**

Zero old pods, and every new pod connected to Anthropic: both conditions have to be true before a change to a Claude Enterprise MCP tunnel on Kubernetes counts as done. The connected state appears as Ready in the pod list. A list where old pods linger and new ones never reach Ready calls for action without delay. Service then rests on the old pods, and each of them serves only up to its next restart.